**Study Notes: Present Practice and Future Direction at Gradient Labs**

Anthropic's case study on Gradient Labs, a company building Claude-based customer support for financial institutions, covers what the platform does, what the company measures and where it is heading.

**What Claude does on the platform**
- It classifies intent and reasons about each query, using the company's knowledge graph to choose the response path.
- It executes standard operating procedures, the complex multi-step processes of financial services, by deciding next steps and using relevant tools.
- It generates natural responses in the tone that regulated financial institutions require.
- It draws on knowledge graph integration to give accurate, contextual answers.

The case study does not state which Claude model version performs these tasks.

**What the company measures**
Gradient Labs puts resolution rates first instead of looking solely at automation percentages. A resolved query is one handled from beginning to end with no human intervention. Dimitri Masin of Gradient Labs said that focusing on 80-90% resolution rates leads to real operational savings.

**What the platform can take on**
With Claude as its core AI foundation, the case study said, Gradient Labs can tackle advanced customer operations use cases such as money laundering and fraud investigations.

**What the company envisions**
In Masin's vision, AI takes the repetitive and often tedious parts of customer support. Human agents are then free to work on more complex issues and to provide exceptional, above-and-beyond service. He compared that level of service to the early days of Monzo.